An MCP server called by the Claude API, through the Messages API or Managed Agents MCP connector, can work out whether to record OpenTelemetry spans of its own. Trace context reaches the server even for unsampled requests, with the caller's sampling choice intact. The server finds that choice in the sampled flag of the `traceparent` it receives, which remains off when the original header had it off.